**Q: Okay, so Claude asked for my weather tool, I ran the function, and now I have a Python dict sitting here. How do I hand it back so that Claude knows which request it belongs to?**

Wrap it in a `tool_result` block. In the Claude API, each `tool_use` block (Claude's request to run a tool) gets one such answer, and `tool_use_id` links the two: set it to the `id` of the `tool_use` block you are answering. The Claude Cookbook's example for the Anthropic Python SDK serializes the dict with `json.dumps`:

```python
import json

tool_results.append(
    {
        "type": "tool_result",
        "tool_use_id": tool_use_block.id,
        "content": json.dumps(tool_result),
    }
)

full_conversation.append({"role": "user", "content": tool_results})
```

Here `tool_results` is a list gathering the turn's results and `full_conversation` is the message history. Append the user turn once, after every tool requested in that turn has been answered.